A newly hired employment counsel has Anthropic's employment-legal plugin set up and wants to know how to put a quick question about a warehouse supervisor's pay to it.

The command is `/wage-hour-qa`, and it takes a `[question]` argument:

```
/wage-hour-qa [question]
```

The wage-hour-qa skill, found in the anthropics/claude-for-legal repository, is meant for any employment law question a user asks. Its description also lists phrases that signal it should be used: "what's the rule in [state]", "is this exempt", "do we have to pay overtime for", and "can we classify this as". So the counsel's question about the supervisor, phrased as "do we have to pay overtime for" the extra shifts, is exactly the kind of request the skill is written to handle, and it answers for the specific state or country concerned.